**Classifying an action by elimination (CloudTrail, Claude Platform on AWS)**

To place an action such as `CreateBatchInference`, `GetSkill`, `UpdateUserProfile` or `ListAccountCost`, ask whether it concerns vaults, webhooks, workspaces, external keys, telemetry destinations, compliance or rate limit increase requests. Those areas are Management events. None of the four examples belongs to them, and neither do inference, model and file actions or the remaining Claude Managed Agents actions. CloudTrail treats everything left over as high-volume, data-plane activity and labels it a Data event.